**Review comments on three draft deployment plans for Claude's Office add-ins**

Each draft below covers one connection path, the route by which the Claude add-ins for Excel, PowerPoint, Word, and Outlook reach a third-party provider.

**Draft A, Vertex AI direct:** "Create a Google Cloud project, enable the Vertex AI API, and deploy the add-in."

*Comment:* Two items are absent. The project also needs Claude model access. Because the add-in authenticates through Google OAuth before calling Vertex AI directly, the plan must include a Google OAuth client configured with the add-in's redirect URI.

**Draft B, keyless Foundry direct:** "Create our own Entra app registration and add the Azure Cognitive Services `user_impersonation` delegated permission."

*Comment:* The registration and the permission are correct for keyless authentication, in which the add-in uses each user's Microsoft Entra ID token instead of the resource API key. The draft stops short, though. The permission has to be admin-consented, and users must hold the Cognitive Services User role on the Microsoft Foundry resource.

**Draft C, LLM gateway:** "Send requests through our Kong gateway and ask Anthropic for the token."

*Comment:* Kong is suitable, as are LiteLLM, Portkey, and others. Requests route through the gateway to the provider we choose, matching the pattern Claude Code uses. The token step is wrong: the gateway URL and the API token both come from our own IT team, and Anthropic cannot provide or reset credentials.